A conference organizer hands speaker research to an agent built on Managed Agents through Claude Models on Google Cloud (Anthropic managed). The developer added a stopwatch hook to the SDK client, hoping to time each model call that the agent makes. Timings show up only for the app's own calls.

That result matches the hook's scope. It is Anthropic SDK middleware, code that runs before the SDK's HTTP client sends a request and after the response comes back. With Managed Agents, it runs on your SDK client's calls to the Managed Agents API. The model calls made by the agent inside its loop are not visible to it.

Middleware support for Managed Agents is in beta and covers all models on the Claude API, Claude Platform on AWS and Claude Models on Google Cloud (Anthropic managed). The stopwatch remains useful for timing the app's requests to the Managed Agents API.